**A deploy record in four parts**

What to check beforehand, what to do during the rollout, what to finish afterward and when to reverse course: these concerns map to four Markdown headings.

```markdown
### Pre-Deploy
### Deploy
### Post-Deploy
### Rollback Triggers
```

Above them sits a header identifying which service or release is shipping, on what date and by which deployer. This layout is the output template of the `/deploy-checklist` skill, found in the Engineering plugin of Anthropic's knowledge-work-plugins GitHub repository.